`sessions.events.list()` is the call that Anthropic's assistant-ui Managed Agents quickstart uses to open an old chat. The returned events are replayed through the reducer, the pure function that turns a session's event log into assistant-ui messages. Tool calls, approvals, denials and the chart are all rebuilt from that log, so nothing can be stale. Killing the server, restarting it and reloading brings back every conversation, because none of it was ever stored in the app.